**Any harm in leaving a vault credential `unrestricted` to save effort?**

*Honestly, I know the one host my tool talks to, but typing out allowlists is tedious. The sandbox can't read the secret anyway, right? This is an environment-variable credential for Claude Managed Agents.*

List the host. It's true that sandbox code holds only a placeholder, but the real key is substituted into requests as they leave, and `networking` determines which destinations can receive it. The `limited` form is strongly recommended because it prevents the key from ever being sent to unauthorized hosts:

```json
"networking": { "type": "limited", "allowed_hosts": ["api.notion.com"] }
```

`{"type": "unrestricted"}` exists for the case where you can't enumerate the domains in advance, which isn't yours. Allow only hosts you trust, since responses reach the sandbox unredacted and a service could echo the key back.